**Fields of `tool_use` and `tool_result` blocks in remote session transcripts**

In a Compliance API remote session transcript, a `tool_use` block has `id`, `name` and `input`, a JSON-encoded string of arguments. A `tool_result` block has `name`, `tool_use_id`, `is_error` and `content`, which holds text items only; non-text items are omitted. Each block has `truncated`, which is also true when the arguments or result are withheld, whatever byte limit the request sets. Passing `-1` to `tool_use_input_max_bytes` or `tool_result_max_bytes` therefore does not restore withheld content.

```json
{"type": "tool_use", "id": "toolu_01AbC...", "name": "...", "input": "{}", "truncated": false}
```